`allowedPluginMarketplaces` in Claude Desktop gained a Sync automatically switch in Setup with v20.24353.0 (2027-01-05). The switch applied to marketplaces with `github` and `git` sources. When turned off, it kept users on the marketplace's current commit and stored the branch or tag for later updates in `syncRef`, a field that only Setup reads. One exception matters: plugins that come from other repositories stay on a version only if they have a `sha`.